The Claude Tag API's power to edit Bundles has an exception. For a Bundle, a named set of access that Claude uses in Slack, the API can generally change parts such as instructions, GitHub repositories, plugins, credentials, and allowed and blocked domains. Certain Bundles can't be changed by the API, and their contents are edited in claude.ai. The API is in beta and available to Claude Enterprise organizations only.